**Revoking compared with stopping in openshell-policy**

The openshell-policy reference (`managed-agents/self-hosted-sandboxes/openshell-policy` in anthropics/claude-quickstarts) gives operators two ways to cut the network access of Claude Managed Agents sessions in NVIDIA OpenShell sandboxes.

| | Revoking | Stopping |
|---|---|---|
| Target | One destination for a profile, meaning one kind of agent | A session, all sessions of an agent, environment or profile, or everything on this sandbox host |
| Method | Delete the rule from `policy.yaml` and add its `host:port` as a line in `revoked.txt` | Run `agentpolicy stop` |
| Recorded in | An ordinary git commit | The agentpolicy ledger, before anything else happens |
| Running sandboxes | They keep the rule until replaced | Their rules are replaced with none and they are stopped |

The two are used together, since a revocation leaves existing sandboxes holding the rule and those sessions should be stopped.

```sh
agentpolicy stop --session sesn_... --reason "what happened"
agentpolicy status
agentpolicy resume --session sesn_...
```

`--agent`, `--environment`, `--profile` and `--all` select the wider scopes, and `status` shows which stops are in force and in which ledger. Once a stop is recorded, the dispatcher hook refuses covered sessions and the proposal reviewer decides nothing for them. Stopping a sandbox ends its worker and tools, and `user.interrupt` ends the session's turn. The emptied network rules took about eight seconds to apply in testing.

Undoing a stop does not restore the earlier state. `resume` must match the scope of the stop, so `resume --session` after `stop --all` leaves that session stopped. When the session next runs, its locked-down sandbox is replaced by one that begins from the profile's current starting policy, without the rules the session had been granted or the files in its `/workspace`. For as long as a stop stands, promote, which drafts policy additions from past use, ignores the covered sessions' grants.